Restricting a Jira Cloud search to a time window means giving a date field such as `created` or `updated` a value to compare against. That value can be a fixed calendar date like `2025-06-01`, or a quoted date and time like `"2025/06/01 14:30"`. It can also be a relative offset such as `-4h`, `-1d` or `-1w`. The jira-api skill of Anthropic's `claude-tag-plugins` repository files all of these forms under "Date math" in its reference for JQL, Jira's query syntax.

```
updated >= -1d
created >= "2025/06/01 14:30"
```